**We skipped async tools, so injection isn't our concern, right?**

*Our Claude Platform agent reads CI output and support tickets through ordinary tools. Users are all trusted staff.*

Prompt injection can happen with any tool, async or not, and trusted users don't rule it out. Tool output can carry text from sources outside your control: a ticket, an email, a build log or a fetched page. An attacker who can influence that text might embed instructions that try to redirect Claude. This is called indirect prompt injection.

Async tools, whose results can appear much later than their calls, raise the chance that fake text passes for a tool's result. They aren't a precondition for the attack. Your tickets and build logs should be treated as untrusted in either setup.